**Which `anthropic-version` value should I send when listing an organization's external keys, and is the header mandatory?**

The header is optional on this endpoint. List External Keys (`GET /v1/organizations/external_keys`, a beta organization endpoint of the Claude API) accepts `anthropic-version` as an optional string header. Anthropic's example requests for it all send the value `2026-10-21`, and that holds for the Claude API, Claude Platform on AWS, and Google Cloud (Anthropic managed) variants alike.

```bash
curl https://api.anthropic.com/v1/organizations/external_keys \
    -H 'anthropic-version: 2026-10-21' \
    -H "Authorization: Bearer $ANTHROPIC_API_KEY"
```

If you include the header and want to match those examples, use `anthropic-version: 2026-10-21`. Authentication is separate from the version header. In the call above it is handled by the `Authorization` header.